The `templates/` folder of the `playground` skill, in Anthropic's claude-plugins-official repository, holds the guides that Claude loads before building an interactive HTML playground. The skill's instructions list six of them:

- `design-playground.md`
- `data-explorer.md`
- `concept-map.md`
- `document-critique.md`
- `diff-review.md`
- `code-map.md`

Claude identifies the playground type from the user's request and loads whichever of these files matches it.